**Identifiers of Experimental and Beta MCP extensions**

The identifier of an Experimental or Beta Model Context Protocol extension carries no compatibility promise between revisions. Under SEP-3392 (created 2026-09-25), a breaking change at either stage keeps the same identifier, so two peers advertising it may have implemented different revisions. Extensions at these stages SHOULD prefer additive changes over breaking ones, such as new optional fields or capability flags in the extension's settings object.